**`include_default=true` on List Workspaces**

`include_default=true` makes List Workspaces return the default workspace of a Claude Console organization, which the call otherwise omits. That workspace has an ordinary `wrkspc_` ID, just like the others. The beta Usage and Cost Analytics API puts this ID in the `workspace_id` field of the default workspace's rows and accepts it in the `workspace_ids[]` filter, so the parameter is how a workspace listing picks up the ID that those rows carry.